`--shutdown-drain-sec` is a flag that Claude Code 2.1.299 added to the `claude self-hosted-runner orchestrator` command. It governs what happens when the orchestrator receives SIGTERM, the termination signal. The orchestrator stops polling, and then it gives the poll in flight and any running spawn hooks up to the specified number of seconds to finish.